**Connect** and **Needs vault** are labels that can show on an MCP server card while you create a session in the Claude Console. In the MCP tunnels quickstart for Claude Platform (research preview), neither one calls for action. The sample MCP server, reached through the tunnel with subdomain `echo` and path `mcp`, requires no authentication, so you can ignore either label and go on to select an environment.